**Q:** Planning a multiagent setup in Claude Managed Agents. The coordinator allows only `docs.example.com`, and a research agent on its roster allows only `arxiv.org`. Each gets its own site, right?

**A:** No, the research agent would get nothing. Allow-lists along the call path intersect, and those two `allowed_domains` lists have no overlap. The web tool stays available to the roster agent, yet every call fails with `url_not_allowed`, and the tool description tells the model about this. Keep each roster agent's allow-list inside the coordinator's. For your case, the coordinator's entry needs both hosts, and the research agent then narrows to one:

```json
{ "type": "web_fetch", "name": "web_fetch", "enabled": true,
  "allowed_domains": ["docs.example.com", "arxiv.org"] }
```